Seeing context summarized more than once during one Claude Messages API call is possible when web search or another server tool is involved. The threshold test is repeated as each sampling iteration begins. How many summaries result depends on where the threshold sits and how much output the request generates. The threshold is the `trigger` of the beta `compact_20260112` edit, known as threshold compaction.